Sixfold growth in enterprise business and fivefold growth in team size were the figures that Tribe AI expected for the year when Anthropic profiled it as a Claude customer. Both numbers were expectations at that time, not reported results. Anthropic's case study described Claude's role as helping Tribe AI get bigger while keeping the speed of a much smaller team.